**Compose or Helm: how settings reach a tunnel's proxy**

An operator who moves an MCP tunnel (Claude Platform, research preview) from Compose to Helm finds the proxy's settings in a different place. With Helm, values placed under `gateway.config.*` fill a ConfigMap when the chart renders, and the proxy, which relays traffic to upstream MCP servers, reads that ConfigMap. With Compose, the proxy reads a YAML file, and its path is `/etc/mcp-gateway/config.yaml`.